**`"resumption": {"type": "enabled"}` does not guarantee a token**

`"resumption": {"type": "enabled"}`, sent with the beta header `resumption-2026-10-08`, turns on Resumable Messages so that the Claude API can pause a long turn and hand back a resumption token. How often a pause is possible depends on the request. Some requests have fewer points at which they can pause, and two examples are requests that include a strict tool and requests that set an output format. Such a request can stop without any token, so its client code needs a path for responses where `stop_details` holds no `available` token.